`grep` and `sed` are the wrong tools for pulling values out of a Claude API JSON response. They match regular expressions against text, but a JSON string may hold any character, so a pattern will break when it meets quotes, escape sequences or content that spans several lines. Shell scripts that call the Claude API with cURL should extract fields with `jq` instead. With the reply stored in a shell variable named `response`:

```bash
stop_reason=$(echo "$response" | jq -r '.stop_reason')
```